When Claude Code drops skill descriptions because the skill listing (the names and descriptions Claude sees in context) has outgrown its budget, you can give the listing more room in either of two ways. For an absolute number of characters, use the environment variable `SLASH_COMMAND_TOOL_CHAR_BUDGET`. For a proportional budget, such as 2% written as `0.02`, use the setting named `skillListingBudgetFraction`.